An online shop owner is happy to let software answer "where is my parcel" questions. She hesitates over letting it handle requests for money back or ended subscriptions, because a mistake there costs real money.

A testimonial on Anthropic's customer support solutions page addresses these tasks directly. Chyngyz Dzhumanazarov, a co-founder and CEO, said: "Claude Sonnet delivers the best accuracy, which is crucial for our highly sensitive use cases like refunds and cancellations." The quotation names a specific model, Claude Sonnet, and gives accuracy as the reason it matters for that company. Refunds and cancellations are his examples of highly sensitive work. The shop owner should read "best accuracy" as Dzhumanazarov's judgment about his own company's use cases, which happen to be the same two that concern her.